**The iOS SDK lifecycle reference in the Zoom plugin**

The iOS SDK lifecycle reference is a file in the contact-center skill of the partner-built Zoom plugin, which lives in Anthropic's `knowledge-work-plugins` GitHub repository. It describes how an iOS app works with the Zoom Contact Center SDK across five topics: context initialization, service initialization, app lifecycle bridging, the rejoin flow and cleanup. The Zoom plugin is a Claude plugin for planning, building and debugging Zoom integrations. Within the repository, the file sits at this path:

```
partner-built/zoom-plugin/skills/contact-center/ios/concepts/sdk-lifecycle.md
```